**My YOLO dataset lives on my own machine. Am I right that the dataset skill in Claude's Ultralytics YOLO plugin only works with data uploaded to Ultralytics Platform?**

That belief is mistaken. The yolo-datasets skill in the Ultralytics YOLO plugin is described as covering datasets in Ultralytics Platform or in local YOLO, so work on a local dataset is within its scope. Its listed uses are uploading, annotating, building, converting, analyzing and debugging datasets. The description also names Platform dataset management and Smart and Batch Annotation among the things it includes. Converting or debugging a dataset that you keep locally is the kind of task the skill is written for.